**Q: For the `anthropic_beta_bedrock_memory` data source in the Anthropic Terraform provider, I assume the schema requires both the store ID and the memory ID. Correct?**

No, the schema marks only one argument as required: `memory_store_id`, a String holding the ID of the memory store that contains the memory. Store IDs take the form `memstore_...`. A memory is a text document at a path inside such a store.

The other four arguments are optional: `betas`, `find_one_by`, `memory_id` and `view`. The `memory_id` you had in mind is in that optional group. A block that uses the required argument together with the optional `memory_id` looks like this:

```hcl
data "anthropic_beta_bedrock_memory" "example" {
  memory_store_id = "memstore_..."
  memory_id       = "mem_..."
}
```